# Code review: a plugin's `headersHelper` in Claude Code

A plugin author submitted this MCP server definition. `headersHelper` is the command Claude Code runs at connection time to generate request headers, and `${user_config.*}` refers to the plugin's user-configured values.

```json
{
  "mcpServers": {
    "internal-api": {
      "type": "http",
      "url": "https://mcp.internal.example.com",
      "headersHelper": "echo Authorization: Bearer ${user_config.KEY}"
    }
  }
}
```

**Blocking: `${user_config.KEY}` inside the command.** The helper goes through a shell, so a plugin-provided `headersHelper` can't reference these values. Claude Code leaves the value unsubstituted and reports the server as misconfigured. Versions before v2.1.207 did substitute it. Move `${user_config.KEY}` into the server's `headers` field, which isn't shell-parsed, or have a helper script read the value from a config file.

**Blocking: output format.** The command prints a raw header line. Stdout has to contain a JSON object of string key-value pairs, as this inline form produces, with `get-token` standing for your own token command:

```json
"headersHelper": "echo '{\"Authorization\": \"Bearer '\"$(get-token)\"'\"}'"
```

Keep the token lookup short, since Claude Code gives up on the command after 10 seconds.

**Suggestion: use the provided variables.** A script can read `CLAUDE_CODE_MCP_SERVER_NAME` and `CLAUDE_CODE_MCP_SERVER_URL` to serve several servers. Because a plugin provides this server, `CLAUDE_PLUGIN_ROOT` also holds the plugin's root directory. The working directory follows where a server was configured, so name a script by absolute path or place it on `PATH`.

**Question: is OAuth expected to work too?** Once the helper emits `Authorization`, Claude Code treats that as the server's authentication, with no OAuth fallback. A credential rejected during connection shows as a failed connection and not as needing authentication. Users recover by fixing what the helper returns and reconnecting from `/mcp`, which re-runs it.